**`terraform apply` is done for our EFS buckets. Anything else to configure per bucket?**

*First time offering Enterprise Frontier Safeguards to our customers through Claude models on Google Cloud. I don't want to overlook something Anthropic expects us to act on.*

Add Pub/Sub notifications to every bucket. Enterprise Frontier Safeguards (EFS, in beta, which Google Cloud calls Preview) has Safety Cases for you to review and Safety Notices, and notifications keep you from missing either. Enable Pub/Sub in the project that holds the bucket, then create one notification per prefix:

```bash
gcloud services enable pubsub.googleapis.com --project=BUCKET_PROJECT_ID

gcloud storage buckets notifications create gs://YOUR_BUCKET \
  --topic=efs-cases --event-types=OBJECT_FINALIZE \
  --object-prefix=review-cases/ --project=BUCKET_PROJECT_ID

gcloud storage buckets notifications create gs://YOUR_BUCKET \
  --topic=efs-cases --event-types=OBJECT_FINALIZE \
  --object-prefix=review-notices/ --project=BUCKET_PROJECT_ID
```

With buckets in several regions, repeat both `create` commands for each one.